**Textbook passage: what thinking changes about conversation history on the Claude API**

A multi-turn application accumulates history, and two platform mechanisms are sensitive to it. The context window bounds how much a model can work with at once. The prompt cache lets repeated prompt content be reused between requests. Thinking on the Claude API interacts with both.

Consider the context window. Thinking is not outside it: it counts against the window, and Anthropic documents the rules for how it is counted. A second question follows, namely which thinking blocks from earlier in the conversation are kept. The answer differs among Claude models. An estimate of context use that ignores thinking, or that borrows one model's retention behavior for a different model, rests on a wrong premise.

The prompt cache raises a different question: what invalidates it? There are documented rules for cache invalidation when thinking is in use. A developer who combines prompt caching with thinking should check the application's requests against those rules before counting on cache reuse.

Extended thinking adds one more place to look. Its rules go beyond budgets and model support to cover interleaving, the structure of a turn, and caching. Caching is therefore treated twice, once among the context and caching rules for thinking and once among the rules for extended thinking.

**Review questions**

1. Why must a claim about retained thinking blocks name a model? (Retention differs from model to model.)
2. An application uses extended thinking with prompt caching. Which extended thinking topics remain after budget and model support are settled? (Interleaving, turn structure and caching.)